**`sandbox.network.deniedDomains` in Claude Code**

`sandbox.network.deniedDomains` is a Claude Code setting that blocks specific domains for the sandbox's network access. It was added in Claude Code 2.1.113 on April 17, 2026. A domain listed there is blocked even when a broader wildcard in `allowedDomains` would otherwise permit it, so the denial wins over the wildcard allowance.